**Q: How do I read Jira workflow definitions, and tell which scheme a given project is on?**

These are two separate calls in the Jira Cloud REST API, both listed in the endpoint reference of the jira-api skill in Anthropic's claude-tag-plugins repository. `GET /rest/api/3/workflows/search` returns workflow definitions. `GET /rest/api/3/workflowscheme/project` shows which workflow scheme a project uses, and you identify the project with the `projectId` param.

```
GET /rest/api/3/workflows/search
GET /rest/api/3/workflowscheme/project?projectId=...
```

Both paths sit under `/rest/api/3/`, the prefix of Jira's platform API, and are sent to your site's base address, such as `https://your-domain.atlassian.net`.